A developer who is checking whether an older Opus model on the Claude API has been deprecated should know one date: June 30, 2025. On that day Anthropic announced a deprecation, and the model it applied to was Claude Opus 3. An integration that names Claude Opus 3 is therefore pointing at a model with an announced deprecation.